# Code review: a team's Claude Code automation commands

A pull request adds these Claude Code CLI commands to a team's tooling. The reviewer's comments follow.

```bash
# 1
git diff main --name-only | claude -p "review these changed files for security issues"

# 2
claude -p "translate new strings into French and raise a PR for review"

# 3
claude "write tests for the auth module, run them, and fix any failures"
```

**Command 1: approved.** Git lists the files that differ from `main`, and the pipe passes that list to Claude Code. The CLI follows the Unix philosophy, so chaining `claude -p` with other tools is an intended use, and this pattern suits bulk operations across files.

**Command 2: approved for CI.** Asking for a pull request is reasonable because Claude Code works directly with git. Opening pull requests, creating branches, staging changes, and writing commit messages are all things it does.

**Command 3: approved.** Tests for untested code are the kind of tedious chore that Claude Code takes on. The same form of command would serve for project-wide lint fixes, merge conflicts, dependency updates, or release notes.

**Suggestion: use hooks for formatting and lint.** The pull request description says developers should remember to format whatever Claude Code edits. A hook handles this. Hooks are shell commands that run before or after Claude Code actions, so one can auto-format after every file edit and another can run lint before a commit.

**Suggestion: move review into CI.** If the goal is automated code review or issue triage in the pipeline, Claude Code supports that through GitHub Actions or GitLab CI/CD.